# How to import an existing deployment into Terraform

The Anthropic Terraform provider (`anthropics/anthropic`, in public beta) manages Claude Managed Agents resources as code. One of these resources is `anthropic_beta_deployment`. A deployment is a configured instance of an agent that binds the agent to an environment, credentials, initial events and an optional schedule.

**1. Describe the deployment in a resource block.** This sample uses the resource name `example_beta_deployment`:

```terraform
resource "anthropic_beta_deployment" "example_beta_deployment" {
  agent          = { agent = { id = "agent_011CZkYpogX7uDKUyvBTophP" } }
  environment_id = "env_011CZkZ9X2dpNyB7HsEFoRfW"
  initial_events = [
    {
      user_message = {
        content = [
          {
            text = { text = "Compile yesterday's orders into report.md." }
          },
        ]
      }
    },
  ]
  name = "Daily order report"
}
```

**2. Run `terraform import` with the deployment's ID.** The command takes the resource address first and the ID second. Replace the placeholder with the ID of the existing deployment:

```shell
terraform import anthropic_beta_deployment.example_beta_deployment '<deployment_id>'
```

**3. Treat `paused_reason` as something to read.** Its two branches, `error` and `manual`, are both read-only. The `manual` branch is the alternative to `error`, and the resource's reference page shows no nested fields beneath `paused_reason.manual`.

**4. Look two levels down for the kind of error.** The failed run's error sits at `paused_reason.error.error`, which is also read-only and has one attribute per error variant. Among those variants are `vault_archived_error`, `vault_not_found_error`, `workspace_archived_error`, `skill_not_found_error`, `session_resource_not_found_error` and `unknown_error`. The reference page gives each of these six a nested schema heading but lists no fields under any of them.